A reporting developer at a retail chain tries to match the audience of a staff questionnaire in Claude against his hand-typed list of department names. "Store Ops" on his list matches nothing.

He should match against the identity provider's values instead. In the Claude API's compliance activity feed (`GET /v1/compliance/activities`), the `claude_survey_created` activity describes the audience of a targeted in-app survey with three optional arrays:

- `audience_group_ids` holds tagged group IDs such as "rbac_group_01HX...".
- `audience_departments` holds the department values the admin selected.
- `audience_cost_centers` holds the cost center values the admin selected.

Department and cost center values appear exactly as the organization's identity provider sends them through SCIM, so they can differ from informal names. `audience_departments` is empty when the survey did not target by department, and `audience_cost_centers` is empty when it did not target by cost center.